**Is the ID for Anthropic's Excel Skill just `excel`?** *Guessing, since the Claude Messages API wants a `skill_id` and I don't have one.*

Close, but the ID is `xlsx`. Anthropic's pre-built Agent Skills go by four short names: `pptx`, `xlsx`, `docx`, and `pdf`. Put one of them in an entry under `container.skills` and set that entry's `type` to `anthropic`. In Python, these are the relevant arguments to `client.messages.create`:

```python
container={
    "skills": [{"type": "anthropic", "skill_id": "xlsx", "version": "latest"}]
},
tools=[{"type": "code_execution_20250825", "name": "code_execution"}],
```

`version` can be left out. If you include it on an Anthropic Skill, the value is either `latest` or a date-style version such as `20251013`. Keep the `tools` line, because Skills require the code execution tool.